**Why an MCP server cannot trust state that it issued itself**

State that leaves a server and returns through a client has passed through an untrusted intermediary, even though the server originally wrote it. For that reason validation is required every time (MUST), and a server that keeps the state in plaintext has to handle the decoded values as untrusted input, checked like any other data a client supplies. Model Context Protocol proposal SEP-2322 (Multi Round-Trip Requests, created 2026-02-03, status Final) sets these rules for requests that carry the `requestState` field.